A dependency-upgrade assistant built on the Claude API looks up the latest release of a library and recommends it. Its test score has slid over several months with no change to the prompt. Reading the failures, the developer sees that the recommended versions are in fact the current ones.

This is staleness, a check in Anthropic's eval health checklist. Cases that reference live facts, such as prices, dates, API responses or library versions, depend on gold answers (the stored expected answers) that can fall out of date. A currently correct answer gets marked wrong against a stale key.

The question to ask of such cases is when the gold answers were last verified. The developer should pick out the cases tied to library versions, check their expected answers against present releases, and correct outdated ones before reading the score as a decline in the assistant.